**Q: I've been using the AI Fluency Framework in my own work for a while, and now my department wants me to teach it. Does Claude Academy have anything for people in my position, or is it all learner material?**

Claude Academy has a course on teaching AI Fluency that fits your situation. Its first lesson, "Welcome & approaches to teaching AI Fluency," takes 30 minutes and is meant for educators who have already worked with the AI Fluency Framework and are ready to teach it to others. The lesson covers the course structure and introduces four ways of teaching the framework: linear, non-linear, focused and two-loops. By the end, you should be able to select and adapt an approach for your students and design learning experiences around it.